Which ID goes first when Python code calls the memory methods of Claude Managed Agents memory stores (public beta)? It depends on whether the call names one existing memory. Listing files and adding a file lead with the store's `memstore_...` ID, as in `memories.list(store.id, ...)` and `memories.create(store.id, ...)`. Reading or changing a particular file leads with its `mem_...` ID and passes the store by keyword, as in `memories.retrieve(memory_id, memory_store_id=store.id)` and `memories.update(mem.id, memory_store_id=store.id, ...)`. All four are methods of `client.beta.memory_stores.memories`.